A city government's IT security officer reads about fast-improving AI models and asks whether defending against them is a job for AI companies alone or whether people in his position are expected to contribute. Anthropic states its view where it sets out its commitment to cyberdefense on its cybersecurity solutions page. It says frontier AI capabilities, meaning those of the most advanced models, are advancing faster than any single team can respond to. It then names five groups that all have a role to play: developers, vendors, researchers, open-source maintainers, and public-sector defenders. The officer belongs to the last group. In Anthropic's account, the pace of change is the reason the work has to be spread across all of these groups.